# Questions and answers: starting with MCP in Claude Code

**What does MCP add to Claude Code?**
The Model Context Protocol (MCP) gives Claude Code tools that aren't in its built-in set. Controlling a web browser, querying a database, and searching an issue tracker are examples. The tools are provided by MCP servers, some of which run on your machine and some as hosted services.

**Is the command line the only way to add a server?**
No. Besides the Claude Code CLI, you can add MCP servers from other surfaces, including VS Code, the desktop app, and the web.

**Which server should I try first?**
The Claude Code documentation MCP server suits a first test of the setup flow, because it requires no authentication and no special configuration. It is hosted at `https://code.claude.com/docs/mcp` and runs full-text searches over the Claude Code docs.

**Must my prompts mention the server?**
Normally they don't have to, since Claude selects relevant tools without being told. When testing a new server, name it anyway so that another tool able to answer the question, like web fetch, doesn't handle it. For a server registered as `claude-code-docs`, a suitable prompt is "Use the claude-code-docs server to look up what MCP_TIMEOUT does".

**Why does `claude mcp list` print `√` and `×` on my Windows machine?**
That command shows each server's connection status, normally with `✔` and `✘`. Some legacy Windows consoles can't display those Unicode glyphs and print `√` and `×` as replacements. The default console on Windows 10 is one of them.